**Retrain the model or improve the prompt?**

An engineering lead at an appliance maker wants Claude to answer questions from repair manuals that a search step retrieves. A teammate proposes training a model further on the manuals, and the lead is unsure whether that beats writing better instructions.

The choice is between fine-tuning (additional training) and prompt engineering (improving what is sent to the model). The evaluation in the Claude Cookbook's Retrieval Augmented Generation (RAG) guide (July 2, 2024) records two advantages of prompt engineering. First, it preserves the model's general knowledge, whereas fine-tuning risks catastrophic forgetting, meaning the loss of that general knowledge. Second, it is more effective at helping the model understand and use external content such as retrieved documents.

The second advantage bears directly on this project. RAG lets Claude draw on internal knowledge bases or support documents, so the retrieved manuals are the external content that the prompt helps Claude use.